**To keep history lean, I plan to strip old "say something" reminders before each new request to Claude Fable 5.2. Any catch?**

Yes, don't strip them. Removing or rewording a reminder edits an earlier turn, and that invalidates the thinking blocks after it. Every reminder stays in `messages`, unchanged, on later requests.

Send each one as a turn-scoped system message, appended after the latest tool results when several tool-calling steps have given the user nothing to read. Set `clear_at: "next_user_message"` on it. This is a beta feature that needs the `mid-conversation-system-clear-at-2026-08-21` header and a platform that supports mid-conversation system messages. Suitable wording:

```text
The user hasn't heard from you in a while: say in a few words what you're doing, then continue.
```